Every time Claude updates, an endpoint administrator at a logistics company pastes a new file location into his security tool's allow rules, and every time a few users lose a morning before he gets to it.

His rule breaks because it matches a path. Claude Desktop on third-party (3P) runs chats, tasks, and Code sessions through a signed binary called the agent helper, and the helper's path contains a `<build-id>` folder. That folder has a 12-character name that differs from one build of the helper to the next.

The fix is to allowlist the helper by signing identity rather than by path, so the rule survives version updates. On macOS, the helper's Team ID is `Q6L2SF6YDW` and its Signing ID is `com.anthropic.claude-code`. On Windows, the helper is Authenticode-signed with the publisher `Anthropic, PBC`.